**Making remote marketplace plugins count as the organization's**

For a plugin from a remote marketplace to be treated as the organization's own in Claude Code, managed settings need to declare it, enable it, and name it in `prependPlugins` or `appendPlugins`. That rule arrived with version 2.1.325 on November 13, 2026. Administrators should not rely on `pluginDigests` for anything, since it was deprecated in that release and Claude Code ignores it.